**Why a Managed Agents thread went idle**

Five reasons can leave a thread of a Managed Agents session (beta, Claude API) waiting: the turn ended naturally (`end_turn`), it is blocked on user input (`requires_action`), errors used up the retries (`retries_exhausted`), the session's budget stopped it (`budget_reached`), or the model's response was refused (`refusal`). Code that already handles `session.status_idle` knows these kinds, because they are identical. Structured refusal details arrive in `stop_details`, which stays `null` if nothing further needs reporting. Both that field and `stop_reason` belong to the `session.thread_status_idle` event.